**I assumed skills downloaded from claude.ai could never execute shell commands on my laptop. True? If not, how do I shut that off in Claude Code?**

That assumption is wrong for terminal and VS Code sessions. There, the `!` commands in a skill synced from claude.ai can run, under Claude Code's usual permission checks.

To stop them, turn on the `disableSkillShellExecution` setting. Consider its reach first, since it isn't limited to synced skills: the same setting also stops `!` commands in skills you wrote yourself and in plugins. If one of your own skills or a plugin depends on `!` lines, those lines will stop running once the setting is on.